`/allium-query` is the command included in the Allium plugin for Claude, a marketplace plugin that queries blockchain data across 135+ chains. The plugin's listing describes it in one line: "Answer a blockchain data question with SQL against Allium." It is the only command that the listing shows, alongside six components and three agents.